# Troubleshooting: Claude Code misbehaves partway through a session

**Symptom.** Something in Claude Code stops working as expected, and you can't tell whether the cause lies in your setup or in the current session.

**Check the setup first.** Run `/doctor` (alias `/checkup`). This bundled skill looks for problems in your installation, settings, extensions, and `CLAUDE.md`, then proposes fixes. Claude applies those fixes after you confirm them. If you want your instructions audited instead, run `/doctor prompt-audit`, optionally followed by a path. That subcommand needs Claude Code v2.1.283 or later.

**Capture a log.** The `/debug` skill turns on debug logging for the current session and troubleshoots by reading the session debug log. A description focuses the analysis:

```
/debug the MCP server tools stopped appearing
```

Logging is off by default unless you launched with `claude --debug`. Running `/debug` mid-session therefore records only what happens from that point forward, and the earlier failure is not in the log.

**Keep a copy of the conversation.** `/export` produces plain text. `/export session-notes.txt` writes directly to that file, and on v2.1.327 or later it refuses if the file already exists. With no filename, a dialog offers to copy to the clipboard or save to a file.

**Tell Anthropic.** `/feedback` sends product feedback about Claude Code. It opens the same dialog as `/bug` and shares its consent step, sending rules, and mid-turn behavior. You choose how much session history to include and confirm before anything is sent. When you're signed in to Anthropic on a first-party connection, the report goes to Anthropic. On a third-party provider, or without Anthropic credentials, it is written under `~/.claude/feedback-bundles/` for you to forward yourself.